For a wedding planning service, a developer increased `MaxTokens` so Claude could write a complete event handbook in one response. Now the Go call to `client.Messages.New()` fails at once with this message, and he suspects an outage:

```text
streaming is required for operations that may take longer than 10 minutes
```

The Claude API never saw the call. The Anthropic Go SDK uses `MaxTokens` to estimate how long a non-streaming Messages request could take. When the estimate is over 10 minutes, the SDK declines to send the request and returns this error itself.

The recommended fix is to stream the response by calling `client.Messages.NewStreaming()` in place of `client.Messages.New()`. A second route exists: passing a non-zero `option.WithRequestTimeout()` directly to the client or the request also prevents the error, though an idle connection can still drop. A timeout on the context does not prevent it.